**Q: Could someone show a full Python example of a Managed Agents agent that uses both Anthropic's Excel skill and a skill I uploaded myself?**

Skills are attached when you create the agent. In Claude Managed Agents (beta), pass both entries in the `skills` array of `client.beta.agents.create`:

```python
import anthropic

client = anthropic.Anthropic()

agent = client.beta.agents.create(
    name="Financial Analyst",
    model="claude-opus-5-6",
    system="You are a financial analysis agent.",
    skills=[
        {
            "type": "anthropic",
            "skill_id": "xlsx",
        },
        {
            "type": "custom",
            "skill_id": "skill_01AbCdEfGhIjKlMnOpQrStUv",
            "version": "latest",
        },
    ],
)
```

The first entry is the pre-built Excel skill, identified by its short name `xlsx`. It omits `version`, so it defaults to `latest`. The second entry is the custom skill: replace its `skill_id` with the `skill_*` ID returned when you created yours. Both types sit side by side in the same array.